Dmitri writes the logging layer for a newsroom's fact-finding tool. He wants to store the agent's visible answers apart from its reasoning and its searches, and to record token counts along the way.

The hosted server from the Claude Cookbook notebook "Hosting your agent" streams the messages of a Python Claude Agent SDK agent as JSON. Each AssistantMessage, a message produced by the model, carries `content`, `model`, `parent_tool_use_id`, `error`, `usage` and `"type": "AssistantMessage"`. The `content` list holds thinking, tool-call or text blocks, and `usage` has counts such as `input_tokens`, `output_tokens`, `cache_creation_input_tokens` and `cache_read_input_tokens`. A tool call from a sample run on `claude-sonnet-4-6` began:

```
data: {"content": [{"id": "toolu_01LpCYD1mQgNAmiDYq55RHyC", "name": "WebSearch", "input": {"query": "AI agent trends 2026"}}], "model": "claude-sonnet-4-6", "parent_tool_use_id": null, "error": null, "usage": ...
```

In that sample, thinking blocks have a `thinking` key and text blocks have a `text` key, which lets Dmitri sort them.